An esports coaching product is adding a feature in which Claude runs code to crunch match statistics and then comments on the results. Teams already pay for their chat usage with their own credentials, and the developer expects the new feature to be charged the same way.

It can't be. In Linked billing (Claude Platform OAuth, a beta), each customer has an OAuth access token that bills only that customer, but requests that use billable code execution can't bill a customer. Such a request is sent as the vendor's operator service account and never with the team's token.

The product thus needs two paths. Coaching chat on `/v1/messages` without billable code execution keeps using the team's access token and bills the team. Statistics requests that use billable code execution go out under the operator service account, like other requests the vendor pays for.